Tourists using a museum audio guide app send complaints in whatever language they speak. The developer's workaround runs every message through a translator first, then feeds the result to an English-only classifier. The alternative on the whiteboard, one trained model per language, looks like even more upkeep.

Those two options are what traditional ML approaches typically require for each supported language: separate models or extensive translation processes. Claude's multilingual capabilities remove the need for both. It can classify support tickets written in various languages, which streamlines support for a global customer base.

For the audio guide, the developer builds ticket routing on the Claude API and passes visitors' messages to Claude as they were written, to be sorted into the app's categories, such as playback problems or purchase questions. There is no set of per-language models to maintain.